Enterprise Frontier Safeguards (EFS), in beta, is for an organization's internal use only. The restriction lifts when Anthropic approves the company to offer EFS to its customers. It does not bar companies with outside users from applying: a company can still submit an application when people outside it use a product that it built on Claude.